A technical lead at a games studio reviews add-ons before her team adopts them. A colleague wants to use an AI helper for making Snapchat effects, and she asks which specific actions its page names.

The Lens Studio extension's listing in the Claude marketplace names three tools:

- Set Lens Studio Property
- Install Lens Studio Package
- Generate Texture

The extension itself is described as an agentic AI system for building, debugging and generating Lenses, the AR effects for Snapchat and Spectacles. Its listed features include installing packages from libraries and generating textures with GenAI, and two of the tool names refer to those tasks. To try it, her colleague launches Lens Studio 5.15 or later before installing, since the extension requires an active Lens Studio session.